Suppose a key holds only `read:compliance_activities` and is used for a Compliance API request that needs one of `read:compliance_user_data` or `read:org_audit`. The request is refused, and the error message names both the scopes on the key and the scopes required:

```json
{"error": {"type": "permission_error", "message": "Missing required scopes. Got: ['read:compliance_activities'] Needed one of: ['read:compliance_user_data', 'read:org_audit']"}}
```

The two lists tell a person which scope a new key must carry. Since messages might be reworded over time, code should detect the failure by its status code and its `error.type`, which is `permission_error`.